**I enabled the sandbox's auto-allow mode, so why does Claude Code still ask me to approve commands in plan mode?**

Sandbox auto-allow doesn't suppress these prompts. If auto mode isn't available to your session, or the `useAutoModeDuringPlan` setting is off, any shell command outside the built-in read-only set asks for your approval during planning, and that holds with the sandbox's auto-allow mode enabled too.

An interactive terminal session with bypass permissions available is the exception, because that rule is applied first and lets planning commands run without a prompt. With auto mode available and `useAutoModeDuringPlan` on, the auto mode classifier, a model that reviews actions for you, handles most of these commands instead.